**Bash tool persistence comes from one long-lived process**

The bash tool for the Claude API (`bash_20250124`) offers continuity between commands because the application keeps a single bash process alive across tool calls. Every command Claude requests runs inside that same process. As a result, three kinds of state carry forward: the working directory, environment variables, and any files a command created. A script written to disk in one call, for instance, is there to be run with `python fetch_joke.py` in a later call.